The Model Context Protocol (MCP) Antitrust Policy places affirmative duties on participants in all Project Meetings, meaning project-related or sponsored meetings, conference calls and other forums. They must adhere to prepared agendas. They must insist that minutes be prepared, be distributed to all participants, and accurately reflect what took place. On every antitrust question related to these meetings, they must consult their own counsel.